A sailing-logbook app turns voyage notes into stories with `claude-opus-4-8` and stores a token whenever a story is left unfinished. Its logs show two similar 400 codes, both handled as "token bad, start over."

Resumable Messages (beta, header `resumption-2026-10-08`) gives the two codes different meanings and different fixes.

`resumption_token_invalid` means that the token is malformed or that Anthropic didn't issue it. The app should send the token unchanged, just as it was received.

`resumption_token_unusable` means that the token expired, that the request falls outside the token's scope, or that the API can't use the token. When scope is the cause, the app sends the request again from inside the scope. In the other cases it continues without a token: retry an earlier resuming request whose token hasn't expired, start again, or ask Claude to continue.